A learner who has notes, PDFs, slides or other documents and wants flashcards, quizzes, summaries or mind maps made from them can find a plugin for that job in the Claude marketplace. It works by linking Claude to the study library that the learner keeps with Kuliko. That partner plugin is named Kuliko AI, and its tagline reads "Your Learning Companion."